Moving a Claude Managed Agents client from the simple Python streaming loop to the reference custom tool loop changes how the developer's two helper functions are defined. The simple loop calls them directly, while the reference loop awaits them, so synchronous definitions have to become `async` ones. The functions in question are `call_tool`, which runs a custom tool, and `approved_by_user`, which collects the approval decision.

```python
# simple streaming loop
approved = approved_by_user(event.name, event.input)

# reference custom tool loop
approved = await approved_by_user(call.name, call.input)
text = await call_tool(call.name, call.input)
```